Marta maintains a Model Context Protocol (MCP) server for a grocery delivery service. A customer wants the assistant to build one order for home and another for an office party, but every item lands in the same cart, because Marta tied the cart to the MCP session.

SEP-2567, "Sessionless MCP via Explicit State Handles" (a Final, Standards Track proposal created 2026-03-11), describes this limit as fixed cardinality: session state exists exactly once per session. The model gets one cart, one browser, or one of whatever the server scopes that way. It cannot have two, and it cannot have zero.

The proposal's alternative is an explicit state handle, an identifier that the server mints and the model passes along. Marta can expose `create_basket()`, which returns a `basket_id`, and have `add_item` take that ID as an argument. Each of the customer's two orders then has its own basket.